**Two ways a statistical claim can overreach**

Anthropic's data plugin, published in the GitHub repository anthropics/knowledge-work-plugins, is designed primarily for Cowork, Anthropic's agentic desktop application, and also works in Claude Code. Its statistical-analysis skill (`data/skills/statistical-analysis/SKILL.md`) is a set of instructions that guides Claude through descriptive statistics, trend analysis, outlier detection and hypothesis testing. Under the heading "When to Be Cautious About Statistical Claims", it describes several ways a conclusion can go further than the data supports. Two of them are the ecological fallacy and false precision.

*The ecological fallacy.* An aggregate trend is a pattern measured across groups, such as countries. The ecological fallacy is the mistake of assuming that such a trend also describes the individuals inside those groups. The skill puts it in general terms: "Countries with higher X have higher Y" does not mean "individuals with higher X have higher Y". Because a pattern in aggregates may not apply at the individual level, Claude is told to be careful about carrying a group-level finding over to an individual case.

*False precision.* The second error concerns how a number is written. In a passage titled "Anchoring on Specific Numbers", the skill tells Claude to be wary of figures that look more exact than the analysis behind them. Its illustration is the forecast "Churn will be 4.73% next quarter", which it says implies more certainty than is warranted.

The two errors overreach in different directions. An ecological claim is stretched in scope, from groups to the people within them. A falsely precise claim is stretched in confidence, with decimal places standing in for certainty that the forecast does not have.